**Our manifests are Kustomize overlays. I was planning to create just a CA and let the Claude Enterprise MCP tunnel stack sort out the proxy's certificate. Will that fly?**

That plan doesn't fit Kustomize. Deploying the tunnel stack with Kustomize, or with `kubectl apply`, requires the "your own server certificate" option, so a certificate authority (CA) alone isn't enough.

The work splits like this:

- You create the CA.
- An Owner (Owner or Primary Owner) adds the CA in claude.ai.
- The CA key stays in your own certificate system.
- You issue the server certificate for the stack's proxy, and you renew it.

The arrangement you described, where the stack's setup component issues and renews the server certificate, belongs to the setup token and "your own CA" options.